**Q: Claude Code feels misconfigured and I don't know where to look. Is there a health check, and will it change files without asking?**

The `/doctor` skill (alias `/checkup`) is that check. It diagnoses problems with your installation, settings, extensions, and `CLAUDE.md`, then proposes fixes. Claude applies those fixes after you confirm them. The full form is `/doctor [prompt-audit [path]]`. To audit your instructions in place of the setup checkup, use the subcommand, optionally with a path:

```
/doctor prompt-audit
```

`prompt-audit` needs Claude Code v2.1.283 or later.